**`content`, `content_size_bytes` and `content_sha256` in a memory object**

These three fields describe the text of a memory returned by the Claude API's beta memory store endpoints. `content` holds the text but is `null` whenever the response uses `view=basic`, where `view` is the query parameter that controls whether content is included. Update a Memory uses `basic` unless told otherwise. `content_size_bytes` and `content_sha256` are always set regardless of the view, which lets a client detect changes without fetching the content.